**Q: I never write `anyOf`, only things like `"type": ["string", "null"]`. The union type limit on Claude Haiku 5.5 can't apply to me, can it?**

It applies. A type array is a union type just as `anyOf` is, and both forms count. For structured outputs on Claude Haiku 5.5, other models numbered 5.5 or lower, and Claude Mythos Preview, a request can have at most 16 parameters with union types, totaled across all of its strict schemas. Each of these parameters uses one of the 16:

```json
{
  "nickname": { "type": ["string", "null"] },
  "size": { "anyOf": [{ "type": "string" }, { "type": "integer" }] }
}
```

Union types are especially expensive because they create exponential compilation cost when the API turns your schema into a grammar.